**Q: I'm a designer, not an engineer, and I've been asked to mock up an MCP App for Claude. Do I have to draw every component from scratch?**

No. A Figma UI kit for MCP Apps for Claude is available, and it contains components and patterns that you can use as a starting point:

https://www.figma.com/community/file/1597641111449594397/mcp-apps-for-claude

MCP Apps are interactive interfaces that appear within Claude's conversational flow, and Anthropic's guidance says that they should inherit styling and conventions from the environment that contains them. Open the Figma community file first and build your mockups from the pieces that it provides, then adapt them to the task your app handles.